**Client ID and secret in hand. What's the pattern for exchanging them for a token that my Rust Claude client sends, and is there anything to watch for?**

Use the `oauth2` crate's client-credentials exchange inside the async function you pass to `credentials()` in the Anthropic Rust SDK (beta). Here `oauth` is a `BasicClient` configured with your ID, secret and token URL:

```rust
let http = reqwest::Client::builder()
    .redirect(redirect::Policy::none())
    .build()?;

let client = ClientBuilder::from_env()
    .base_url("https://gateway.example.com")
    .credentials(async move || {
        let request = oauth.exchange_client_credentials();
        let token = request.request_async(&http).await?;
        anyhow::Ok(AccessToken::new(token.access_token().secret()))
    })
    .build()?;
```

The part to watch is the HTTP client for the token request. Build it with `.redirect(redirect::Policy::none())`, which keeps your client secret from being passed along to another address. `reqwest` and `redirect` are imported through `oauth2`. Add `.expires_in(lifetime)` to the token when the server supplies a lifetime.